Hannah leads a data team and asks Claude Code to add an allow rule to her project's `.claude/settings.json`. The edit is refused outright. She switches permission modes and tries again, expecting at least a prompt, and gets the same refusal.

The likely cause is the setting `permissions.blockWritesOutsideWorkingDirectories`. While it is on, Claude Code refuses writes to settings files made with the `Write`, `Edit` and `NotebookEdit` tools, and it does so in every permission mode. That covers Manual mode, `acceptEdits`, `plan`, `auto`, `dontAsk` and even `bypassPermissions`, which otherwise allows writes to protected paths, the locations that hold repository state and Claude's own configuration.

Changing modes therefore won't help Hannah. While that setting stays on, she can open the settings file in her editor and add the rule herself.